# How to roll out Claude Code 2.1.287 across a team

Administrators moving to Claude Code 2.1.287, released October 1, 2026, have four infrastructure items to check.

1. **Decide on the context window.** On Bedrock, Vertex, Foundry and the Claude apps gateway, the release gave Opus 4.7+ and Fable a 1M context window by default, without the `[1m]` suffix. To stay at 200K, set:

   ```
   CLAUDE_CODE_DISABLE_1M_CONTEXT=1
   ```

2. **Review OpenTelemetry handling.** The `user_prompt` event gained `prompt_text`, a duplicate of `prompt` intended for backends that nest dotted keys. If your pipeline already drops or masks `prompt`, apply the same treatment to `prompt_text` in every one of those places.

3. **Test each MCP server.** Servers using the 2025-11-25 version of the Model Context Protocol (MCP) became able to show URL prompts, such as a link for signing in. For any server that fails to connect once the update is installed, add the following to its MCP config entry:

   ```json
   "bareElicitationCapability": true
   ```

4. **Look at self-hosted runner machines.** The self-hosted runner received a built-in `gh api`. It handles REST only. It was added for sessions that use Anthropic-managed git, on macOS and Linux machines that do not have the GitHub CLI installed.

Confirm the installed version on each machine with `claude --version`.